Historical Performance is a level 2 heading in the Financial Analysis part of the report that Anthropic's initiating-coverage skill assembles in Task 5, Phase C. Under it Claude is told to write 1,200-1,800 new words. The data comes from the `Income Statement` and `Revenue Model` tabs of `[Company]_Financial_Model_[Date].xlsx`, and Claude calculates key metrics such as revenue CAGR (compound annual growth rate), for example from 2020-2024. The paragraphs should open with specific numbers before explaining what drove the growth.